"I never set up anything custom," says Priyanka, a high school librarian, looking at her connected apps in Claude. A research tool she once picked from the catalog has stopped appearing as a named catalog entry and is now marked as custom.

The likely cause is that the tool's provider updated the endpoint URL, the address of its MCP server, behind its listing in the Claude Connectors Directory. Priyanka's connector still points at the address it was installed with, so it no longer matches the updated listing. Claude therefore labels it as a custom connector instead of a named directory connector. The connection keeps working and her authentication is unaffected. If she wants to be on the updated endpoint, she removes the connector, adds it again from the directory, and authenticates with the service when Claude prompts her.